A startup's tech lead wants to try two newer Claude models in a customer-support bot, but the project's lockfile pins the client library to a release from mid-September 2026. She needs to know how far to upgrade.

The Anthropic TypeScript SDK added support for `claude-opus-5-5` in version 0.128.0, released on 2026-09-22. That release also added inline tool definitions and MCP tool-list pinning, in an entry marked beta. MCP is the open standard that the pinning feature relates to. The model `claude-sonnet-5-5` came six days later, in version 0.129.0 (2026-09-28).

If she only wants `claude-opus-5-5`, version 0.128.0 is the first release that includes it. To compare `claude-opus-5-5` with `claude-sonnet-5-5` from the same codebase, she should move to 0.129.0 or a later version.